Port 4010 is where a mock API server, built on Node, answers during testing of the official C# SDK for the Claude API, unless `TEST_API_BASE_URL` directs tests to another address. Most tests never contact it, including the generated `Models` tests; its only users are the generated `Services` tests and the `*MultiClientTest` wrappers around them. Tests that reach real cloud providers stay off unless `ANTHROPIC_LIVE=1` is set. In anthropics/anthropic-sdk-csharp the mock is `./scripts/mock`, and this command launches it first:

```bash
./scripts/test
```